Owner email alerts in the Enterprise Admin Console, the Anthropic-hosted console for Claude Desktop 3P configuration, report certain setting changes along with the identity of the administrator who made them. An alert goes out when a change affects where users' Claude Desktop apps connect or sign in, or what can run on their devices. Adding, removing, or reordering permission policies counts as such a change.